Suspect parts still inside the plant are handled at two speeds. Those at a cell or machine usually call for immediate action: the next operation stops and the parts are held at the cell. They are located through `inventory` rows there together with `production_output`. Those in a warehouse or cage, located through the `inventory` rows for that place, typically go to quarantine the same day with the nonconformance report (NCR) reference tagged on them. In Anthropic's Claude for Manufacturing plugin, the `ncr-writeup` skill calls the first group `wip_at_machine` and the second `finished_goods`.